**Specification for a fake Claude Tag Bundle-target service in unit tests**

Code that attaches Claude Tag Bundles to Slack channels or workspaces can be tested offline against a fake, provided that the fake copies the real rules. The Claude Tag API is in beta and restricted to Claude Enterprise organizations. A Bundle target is its record of one attachment.

1. **Issue opaque IDs.** The fake must never return a channel's or workspace's ID as a target ID, since the real API doesn't.
2. **Keep IDs stable.** One Bundle paired with one channel or workspace always maps to one target ID. An attach, detach, attach sequence ends with the ID it began with.
3. **Omit the Bundle ID from targets.** Real targets don't hold it.
4. **Demand both IDs on target requests.** The Python SDK call to imitate is:

```python
client = anthropic.Anthropic()

target = client.beta.organization.claude_tag.bundles.targets.retrieve(
    "btgt_011CZkZpBv9yQd6wKhAr8MnU1CZkZwPd5fSj8tMxUr3ZcH",
    bundle_id="capp_011CZkZjLP1cWxj5EtMmdgbq",
)

print(target.type)
```

5. **Make repeats asymmetric.** Attaching an attached Bundle yields `200` and the existing target. Detaching a second time yields `404`.
6. **Model on-call refusals.** Flag one fixture Bundle as the on-call Bundle, and one fixture channel and one fixture workspace as managed by an on-call setup. Attach and detach each answer `400` when a flagged fixture is involved.
7. **Leave settings alone.** Snapshot the channel's or workspace's settings before each attach and detach, and assert that they're equal afterward.

Rules 1 and 3 catch the most convenient shortcuts: a fake that reuses Slack IDs or embeds the Bundle ID lets code pass its tests while depending on data that the API doesn't provide.